**Code review: a Claude Managed Agents module for the Anthropic Terraform provider**

The pull request adds a skill, a delegation list, and a memory document. These are the relevant fragments:

```hcl
# anthropic_skill; SKILL.md frontmatter has name "my-skill"
file {
  path    = "my-skill/docs/SKILL.md"
  source  = "SKILL.md"
  content = "Draft text"
}
file {
  path   = "assets/logo.png"
  source = "logo.png"
}

# anthropic_beta_agent, inside multiagent_20261001
subagents = { enabled = { predefined_agents = [{ id = anthropic_beta_agent.researcher.id }] } }
```

**Comment 1.** The first `file` block sets both `source` and `content`. A block takes `path` plus exactly one of them: `source` for a file on disk, or `content` for inline text. Drop one.

**Comment 2.** `SKILL.md` must sit directly in the top-level folder, so change the path to `my-skill/SKILL.md`. The folder name already matches the frontmatter `name`, as required.

**Comment 3.** Using `source` for the logo is right, because binary files work there. Its `path` needs the shared top-level folder, though: `my-skill/assets/logo.png`.

**Comment 4.** `predefined_agents` lists the agents this one can delegate to, and the entry lacks its `agent` wrapper. The shape is `{ agent = { id = ..., version = ... } }`, in the `workflows` list as well. The description says the agent should also delegate to copies of itself, so add `{ self = {} }`.

**Comment 5.** The `anthropic_beta_memory` resource manages the content of a document that the agent edits during sessions, so Terraform can overwrite those edits. Since the agent owns this document, add:

```hcl
lifecycle { ignore_changes = [content] }
```